**We run Kong, not LiteLLM. Can we still do single sign-on for Claude Desktop, and what do we configure?**

You can. Kong, Envoy, and Azure API Management all validate JSON Web Tokens, so configure a JWT validation policy equivalent to the LiteLLM one. It uses the same three values, shown here for Microsoft Entra ID:

- JWKS URL (the signing keys): `https://login.microsoftonline.com/YOUR_TENANT_ID/discovery/v2.0/keys`
- Audience: the Application (client) ID of the app registered for Claude Desktop
- Issuer: `https://login.microsoftonline.com/YOUR_TENANT_ID/v2.0`

Together they make the gateway accept a bearer token only if your tenant issued it for this application. Include the audience, or tokens issued to other applications in your tenant will be accepted too. The step of creating user records applies only to LiteLLM, so skip it on these gateways.